A QA engineer named Sofia is listing failure cases for a tool that edits Claude Tag settings on Slack channels. The permission failures are done, and she still needs test cases for "not found" and "conflict" responses.

The tool calls the Claude API's beta Update Slack Channel endpoint, `POST /v1/organizations/claude_tag/slack_channels/{id}`. Three of its specific codes fall under those statuses, each delivered as `error.details.error_code` in the response body:

- `environment_not_found` comes with HTTP 404.
- `slack_channel_set_up_environment_not_found` also comes with HTTP 404.
- `slack_channel_set_up_settings_conflict` comes with HTTP 409.

Since two codes share 404 and one name ends with the other, Sofia's tests should compare the full string exactly and not search for a substring. She also adds a case for the general HTTP errors, which any Claude API method can return.